**Connecting an SSH-only or native-protocol service to Claude Tag**

A database that speaks only its native wire protocol, or a server reachable only over SSH, needs an HTTP API in front of it before Claude Tag can use it from an Anthropic-hosted environment. A direct connection over those protocols isn't possible there. The limit comes from Agent Proxy, which in that environment carries HTTP and HTTPS traffic and no other protocol.